A data analyst named Wen notices that Claude can reach her team's S3 bucket with some commands but not others. Her admin had added a single wildcard entry for the region and assumed it covered everything.

In a Claude Tag AWS role connection, which lets Claude act as an IAM role, a wildcard in the allowed hosts covers subdomains only. So `*.s3.us-west-2.amazonaws.com` matches `example-reports.s3.us-west-2.amazonaws.com` but does not match `s3.us-west-2.amazonaws.com`. The AWS CLI and SDKs use both forms for S3, so each region needs the plain host and the wildcard:

```text
s3.us-west-2.amazonaws.com
*.s3.us-west-2.amazonaws.com
```

If the team also works in `us-east-1`, that region needs its own pair plus `*.s3.amazonaws.com`, the older global S3 address that some tools still use there. The admin can add the entries in the connection's **Edit connection** dialog.